# Troubleshooting Inference hooks: a file that should be denied went through

**Symptom:** A Claude Enterprise organization uses Inference hooks file checks (beta), in which its AI security server gets a file frame for each covered upload and returns allow or deny. An upload that the rules forbid was accepted.

**Repeat the test properly.** Allow about a minute after enforcing, then upload a denied file in a claude.ai chat and look for both the refusal and a deny in the server's records. Plain text and code files are poor test cases because they might get no file check. If the file still passes, review **Recent errors**, the rules, **Enforce verdicts**, **Mode**, **Requests inspected (%)**, and **Who is inspected**.

**Likely causes:**

- *The server predates file frames.* Such a server normally replies `allow`, as the protocol directs for unknown frame types. Changing **Failure handling** has no effect on this, so add file frame rules.
- ***Check files** is off, or the upload isn't covered.* The switch defaults to off and doesn't cover every upload. While it is off, the size limit doesn't apply. Turning it off also disables **Send file content**, which must be re-enabled separately.
- *The file fell outside the sample.* With **Requests inspected (%)** below 100, unsampled requests and files proceed uninspected, even under **Block the request**. A value of 0 turns inspection off. Each request rolls once for its whole conversation turn, so results can differ between turns.
- *The file was oversized.* When **Files over the limit** is **Allow with no check**, no frame is sent, and a member can bypass the check by enlarging a file. The default, **Block**, refuses it except in shadow mode or outside the rollout percentage.
- *The plan changed.* Moving to a HIPAA-ready Enterprise plan removes file checks with no notice on the settings page. Those organizations, and a few other types, can't use file settings or turn off **Check prompts and tool calls**.